**Q: Odd bug in our browser video app built on Zoom's Video SDK. If someone joins late, after everybody else already has their cameras on, the latecomer doesn't see any of them. What are we missing?**

This is known behavior in the Zoom Video SDK for Web. When a user joins a session that is already in progress, the videos of existing participants do not render automatically. Your app has to handle them itself: manually iterate over the users returned by `getAllUser()` and call `attachVideo()`. Since `attachVideo()` returns a VideoPlayer element, append that element to the DOM as well.

The Zoom plugin's video-sdk/web skill, in Anthropic's knowledge-work-plugins repository, records this under "Peer Videos on Mid-Session Join" and refers to `examples/video-rendering.md` for details.